**How to Draft the Confidentiality and Privacy Section of a Protocol**

Section 10.1.3, Confidentiality and Privacy, of the FDA clinical protocol template in Anthropic's clinical-trial-protocol skill (anthropics/healthcare repository) describes how a trial protects participant privacy and participant data, including but not limited to forms, records and samples. A draft can be built in four steps.

**Step 1: Set out the procedures.** Include the procedures for maintaining participant confidentiality, the privacy protections, any special data security requirements, and record retention per the sponsor's requirements.

**Step 2: Describe who would have access to records.** The template names the investigator and other study staff, the clinical monitor, funding institutions, representatives of the National Institutes of Health (NIH) Institute or Center (IC), the Investigational New Drug (IND) or Investigational Device Exemption (IDE) sponsor, representatives of the Institutional Review Board (IRB), regulatory agencies, and representatives of the pharmaceutical company supplying the product to be tested. It also suggests considering whether monitors or auditors outside the study investigators will need access.

**Step 3: State how data relates to identity.** Among the items offered for consideration is whether identifiers will be attached to data and samples, or whether data will be coded or unlinked. If data is unlinked or coded and additional information is available, such as age, ethnicity, sex or diagnosis, discuss whether that information might make specific individuals or families identifiable.

**Step 4: Account for the key, if data or samples are coded.** Describe how access to the "key" for the code will be limited. Add the security measures, for which the template mentions a password-protected database, a locked drawer or other means, and list the names or positions of the persons who can access the key.